In an effective organization settings response from Anthropic's Compliance API, the top-level `organization_id` is a UUID with no prefix:

```json
"organization_id": "91012d09-e48b-438e-a489-1bebfd8fa6f9"
```

It equals the `uuid` field that the List organizations endpoint returns for the same organization. Activity Feed, chat, and project records also have a field called `organization_id`, but theirs uses the `org_`-prefixed form, which the settings response does not use.